The primary thread is the place to run long MCP Tasks in Claude Managed Agents (beta) on Claude Platform on AWS. An MCP Task is an MCP call, in a session with async tools, that can outlast the usual time limit. On that platform the session requires reauthentication 6 hours after the last user event, and a `user.message` sent before then avoids it. The message doesn't reauthenticate a subagent's thread.